**Blocked by Claude Tag read-only mode. Can I get our owner to make the edit for me?**

*I figure higher permissions will get it through.*

The owner will be refused too. While Claude Tag read-only mode is on, claude.ai and Slack reject the restricted kinds of manual change from every person, organization owners included. Those kinds cover things like turning Claude on or off and changing its instructions or model, apart from the exceptions in the Claude Tag read-only mode rules. The mode doesn't limit the Claude Tag API (beta, Claude Enterprise organizations only), so use your scripts or Terraform configuration where an endpoint exists. Where none exists, an owner has to turn the mode off in claude.ai before the change can be made.